**Where the types of a new `$` noun live**

Types for a noun added to Claude Code's `$` object need one owner and one location. The owner is whichever mod (a Claude Code plugin built around a hooks module) adds the noun during the `engine.create` fold. The location is a single declaration file that imports nothing and has two jobs: exporting the noun's constituent types under names taken from the noun, and declaring the noun itself on `EngineInterface` in `claude-code`. That file sits in the mod's folder at `types/index.d.ts`, and the mods README in anthropics/claude-code calls it the noun contract.